"I took the scheduling tools out of that channel an hour ago, so why can Claude still use them?" asks the developer of a fitness studio's booking app. Months earlier, a colleague had given the same tools to the entire Slack workspace.

With the Claude Tag API (beta, for Claude Enterprise organizations only), such a set of tools is a Bundle, and each attachment to a channel or workspace is a Bundle target. A detach request removes exactly one target. Claude keeps the Bundle's access through whichever attachments remain, and one on the workspace reaches that workspace's channels. Taking the access away from this channel therefore means looking up where the Bundle is attached and detaching the workspace target too, which removes that attachment for the workspace's other channels as well. Even then, sessions that are already running might keep the Bundle's plugins and instructions.